Kofi administers his company's project tracker. Before he lets an automated legal assistant connect, he wants to know which part of it will read the raw tickets and whether that part can change anything.

For Launch Radar, the Claude Managed Agent template in anthropics/claude-for-legal, the answer is a worker named `tracker-reader`. The template treats tickets as untrusted input, since anyone who files one can put arbitrary text in it, and `tracker-reader` is the only one of its three tiers that touches that content. Its tools are limited to `Read` and `Grep`. Its connectors to Linear, Jira (atlassian) and Asana are read-only, so it cannot edit Kofi's tickets.

What it returns is also constrained: a length-capped, schema-validated JSON list of launches. The `risk-classifier` worker then works from that validated list.